**Q: I'm coding a cost calculator that covers several Claude models. Can I hardcode one multiplier for prompt cache reads?**

A: No, look it up per model. A prompt cache read is priced as a share of the model's base input price, and that share has three tiers:

- **2.5%:** Claude Fable 5.2, Fable 5.1, Mythos 5.2, Mythos 5.1
- **5%:** Claude Opus 5.6, Opus 5.5, Sonnet 5.6, Sonnet 5.5
- **10%:** the other models

Here is a test case for your calculator. Claude Opus 5.6 has a base input price of $4 per million tokens, and 5% of that is $0.20, which is its cache read price. A flat 10% would have given $0.40, double the real figure.